# Questions and answers: reading lists in the Claude API's beta Organization endpoints

**In what order does a telemetry destination's workspace list arrive?**
The newest entry comes first. A telemetry destination is an OpenTelemetry destination registered for the organization, and its list is read with `GET /v1/organizations/telemetry_destinations/{destination_id}/workspaces`. Appending `/{workspace_id}` gives the path where `POST` adds one workspace and `DELETE` removes one.

**Are project tag keys and their values sorted the same way?**
No. `GET /v1/organizations/apps/project_tag_keys` puts the organization's newest tag key at the top. The values on one key's list, from `GET /v1/organizations/apps/project_tag_keys/{project_tag_key_id}/values`, are ordered by their lower-case form.

**Can an archived tag key still be retrieved?**
Yes. `GET /v1/organizations/apps/project_tag_keys/{project_tag_key_id}` returns a tag key, archived or not.

**Which RBAC Group leads the list of groups with Claude Code managed settings?**
The one with the highest precedence. `GET /v1/organizations/claude_code/managed_settings/rbac_groups` lists the RBAC (role-based access control) Groups that have such settings, from highest precedence down.

**How are an organization's webhook endpoints found?**
`GET /v1/organizations/webhooks` lists them, and a `POST` to that same path creates a new one. For a single endpoint, `/v1/organizations/webhooks/{webhook_endpoint_id}` takes `GET` to retrieve it and `DELETE` to delete it.

| List | Order |
|---|---|
| Telemetry destination workspaces | Newest entry first |
| Project tag keys | Newest first |
| Project tag values | By lower-case form |
| RBAC Groups with Claude Code managed settings | Highest precedence first |